**Asked by a backend engineer: We wrote our own thin HTTP wrapper and stream parser for the Claude API. Does all of that get thrown out on Claude Models on Google Cloud (Anthropic managed)?**

Most of it stays. The request bodies you build, the streaming behavior you parse and the responses you read on Claude Models on Google Cloud (Anthropic managed) match the Claude API. The `anthropic-version` and `anthropic-beta` headers carry over as well.

The URL is what differs: requests go to the host `claude.googleapis.com`, and the workspace ID is part of the URL. For raw HTTP, authentication changes too. Send `Authorization: Bearer <Google access token>`, and send neither `x-api-key` nor `anthropic-workspace-id`. If you switch to an SDK client, let it build the endpoint; don't write it by hand.